**Q: Surely the easiest savings come from deleting the instructions my Claude API agent never follows? Those tokens are pure waste.**

They are dead weight, but removing them will not cut cost. Suppose you count, across existing transcripts, the artifacts an instruction demands, subtract the prompt's own copies of each marker, and end up near zero. The model is ignoring that text. Because it triggers no tool calls or other extra actions, it is nearly free for as long as it stays cached. Prompt cost scales with the actions triggered, so the money sits with instructions that are being followed. Note the condition: the "nearly free" result depends on caching, so check that `cache_read_input_tokens` is nonzero in responses.